During a standup, a developer mentions that he pasted a config file containing a password into a Claude Enterprise chat last week. Marisol, the security lead, realizes that she found out only by luck.

Nightfall AI's integration with the Claude Compliance API detects sensitive data in Claude Enterprise chats and file uploads. It covers personally identifiable information (PII), protected health information (PHI), payment card data (PCI), secrets, and source code. It provides admin alerts, end-user notifications, and an audit trail in the same workflow as other SaaS connectors.

The integration is monitor-only, so Marisol should treat it as a way to find out and follow up, not as a way to block the paste. To set it up, the Primary Owner enables the Compliance API from Organization settings > API, an access key is created, and she follows the Nightfall AI setup guide.